**Can I mark a fix "done" or "in progress" in a preserved-thinking report?** *Those are our usual ticket states.*

The report for a Claude API preserved-thinking migration, which covers fixes for edits that invalidate earlier `thinking` blocks, has its own three tags. Each change carries exactly one:

- *applied and measured*: the diff is in, with break share and first-break turn before and after, plus an eval score where an eval exists.
- *proposed*: the diff is written up with its expected effect.
- *needs an eval*: the fix affects behavior and has no eval yet, safety fixes aside.

When no eval exists, a minimal one starts from a frozen set of 20-30 real conversations from your capture.